**Design note: porting external key creation to Google Cloud (Anthropic managed)**

Our script creates external key configs, the organization-scoped records that point to a KMS key, through the Create External Key endpoint. It now needs to run against Google Cloud (Anthropic managed), and this note lists what changes.

The URL gains a project-scoped prefix on `claude.googleapis.com`, with the location `global` and the segment `claudeOrganization/invoke` ahead of the familiar path. Credentials come from `gcloud`, which prints an application-default access token for the Bearer header:

```bash
curl https://claude.googleapis.com/v1/projects/$ANTHROPIC_GOOGLE_CLOUD_PROJECT/locations/global/claudeOrganization/invoke/v1/organizations/external_keys \
    -H 'Content-Type: application/json' \
    -H 'anthropic-version: 2026-10-21' \
    -H "Authorization: Bearer $(gcloud auth application-default print-access-token)" \
    -d '{
          "provider_config": {
            "kms_arn": "arn:aws:kms:us-east-1:111122223333:key/abcd1234-5678-90ab-cdef-000011112222",
            "type": "aws"
          },
          "user_profile_id": "uprof_01SDCCSbTxrXDpWc1phhtcfK"
        }'
```

The script can share its body, its path suffix `/v1/organizations/external_keys` and its `anthropic-version: 2026-10-21` header across the Claude API, Claude Platform on AWS and Google Cloud, because the example calls for all three match on those points. Base URL and authentication should be per-platform settings. The header `anthropic-workspace-id: $ANTHROPIC_AWS_WORKSPACE_ID` belongs in the AWS branch, since only the Claude Platform on AWS example sends it, alongside its `Content-Type: application/json` and version headers.

For response parsing, the example 200 body for this request is the reference. There, `provider_config` comes back with `kms_arn`, `type: "aws"`, `region: "us-east-1"` (derived from the ARN when the request omits it) and the deprecated, ignored `role_arn`. The parser should treat `attachment` as an object, such as `{"type": "attached"}`, expect `geo` as `"us"`, and read `created_at` and `updated_at` as date-time strings like `2024-10-30T23:58:27.427722Z`.